`agent.ID` is the handle by which a Claude Managed Agents (beta) agent is used after its creation. Agents persist, so the intended pattern is to create one once and refer to it by this ID from then on. If agents and environments have to be created in C# code, put those calls in a setup step and store the resulting IDs. In the example, `storedAgentId` and `storedEnvironmentId` are strings saved by such a step.

```csharp
var session = await client.Beta.Sessions.Create(new()
{
    Agent = storedAgentId,
    EnvironmentID = storedEnvironmentId,
    AsyncTools = new BetaManagedAgentsSessionAsyncToolsEnabledParams(),
});
```